The fhir-developer-skill is a FHIR API development guide for building healthcare endpoints, stored at `plugins/healthcare/skills/fhir-developer/SKILL.md` in Anthropic's GitHub repository anthropics/healthcare. It applies to four kinds of work: creating FHIR REST endpoints (Patient, Observation, Encounter, Condition, MedicationRequest), validating resources with proper HTTP status codes and error responses, implementing SMART on FHIR authorization and OAuth scopes, and handling Bundles, transactions, batch operations or search pagination. The skill belongs to the Claude for Healthcare plugin, which is experimental and provided as-is for evaluation against test/sandbox systems. That plugin is not validated for clinical use and is not a medical device.